Splitting a semester's curriculum into forty tiny requests was Anil's workaround. His Python lesson planner raised `ValueError` whenever he asked Claude Opus 5.6 for the whole plan in one non-streaming call with a large `max_tokens`.

That error is a guard in the Claude API Python SDK, which refuses non-streaming requests estimated to exceed about 10 minutes because idle connections drop. Any one of three changes suppresses it:

1. Pass `stream=True` to `messages.create()`. This yields raw events, with no final message accumulated.
2. Switch to `messages.stream()`, the recommended helper, which accumulates the message.
3. Explicitly override `timeout`.

Anil wants the finished plan as one message, so the second option suits him:

```python
with client.messages.stream(
    model="claude-opus-5-6",
    max_tokens=64000,
    messages=[{"role": "user", "content": "Plan a full semester of algebra"}]
) as stream:
    plan = stream.get_final_message()
```